While testing a recipe-planning backend, a developer trades an identity token for Claude API access and it works. He sends the identical token a second time and the exchange fails, although the token has not expired.

Workload Identity Federation, which exchanges a signed JWT from an identity provider for a short-lived Anthropic access token, treats any identity token carrying a `jti` claim as single-use by default. Every exchange has to present a JWT that was never exchanged before, so the second attempt is rejected as a replay.

He can confirm this in the Claude Console. The authentication history page, `platform.claude.com/keys/workload-identity?tab=history`, shows the failure with the reason `jti_reused`. To continue testing, he obtains a new JWT from the identity provider and presents that one in the next exchange.